**Valuation Reviewer (Claude marketplace plugin)**

Valuation Reviewer is a plugin listed in the Claude marketplace on claude.com. Its listing sums it up in one line: "Ingests GP packages, runs valuation template, stages LP reporting." A GP is a fund's general partner, the party that manages the fund, and LPs are the limited partners who invest in it. The plugin therefore works in three steps. It takes in the packages that come from the GP, puts them through the valuation template, and then stages the reporting meant for the LPs.